Prompt caching keeps matching when old turn-scoped reminders stay in `messages`. A turn-scoped reminder is a `role: "system"` message with `clear_at: "next_user_message"`, a Claude Messages API beta under the `mid-conversation-system-clear-at-2026-08-21` header, that stops reaching the model once a later user message exists. Since it needs no removal, the earlier messages are identical from one request to the next. Caching itself is opt-in and requires a `cache_control` field in the request.